While building a code-review assistant for a game engine, a developer swapped four Claude models in and out of the same script, never touched any setting, and assumed she was comparing them on equal terms. She wasn't quite: effort, the Claude Platform setting that exchanges cost for intelligence, has a default that depends on the model.

Anthropic's notes for its internal agentic-coding benchmark give these defaults:

- Claude Opus 5.5: `medium`
- Claude Sonnet 5.5: `high`
- Claude Fable 5.1: `high`
- Claude Fable 5.2: `high` on the Messages API

So an untouched Claude Opus 5.5 run is at `medium`, while the other three run at `high`. For her comparison, she can choose an effort level explicitly for each model and record it beside every score and cost, or label each result as measured at that model's default.